To watch a firmware-changelog agent while it works, an embedded engineer wrote a small loop that prints the session's activity to a terminal pane. The loop needs fixing every few days, and a fuller look still means hunting for the right session in a browser.

For Claude Managed Agents, a beta offering on the Claude API and Claude Platform on AWS, one command in the `ant` CLI does both jobs:

```
ant beta:sessions connect
```

It can follow the session in the terminal, which replaces the home-made loop. It can also open the Claude Console's session viewer, the same one reached from the Sessions page, with its timeline minimap, transcript, and Inspector panel. Only Developers and Admins can access that viewer.